An investment committee member at a pension fund is handed one estimate of an asset's worth. She asks how wide the range around it is and how likely the fund is to lose money.

The `creating-financial-models` skill, a custom skill for Claude in Anthropic's claude-cookbooks repository, answers such questions with the output of its Monte Carlo simulation, a method that runs thousands of scenarios with probability distributions. That output has four parts. The first is a probability distribution of valuations. The second is confidence intervals, such as 90% and 95%. The third is a statistical summary with the mean, median and standard deviation. The fourth is risk metrics, namely VaR (value at risk) and probability of loss.

Her question about the range is met by the distribution and the confidence intervals. Her question about losing money is met by the risk metrics.